Kuliko AI, a plugin that connects a Kuliko study library to Claude, has seven sharing tools in its Claude marketplace listing:

```
create_share_group
get_share_group
list_share_groups
add_share_group_member
remove_share_group_member
list_outgoing_shares
revoke_share
```

Judging by the names, three tools create, get and list share groups, and two add or remove a group's members. The final pair lists outgoing shares and revokes a share.